**Q: Can I grab an Agent Proxy key first and deal with my Claude Code runners afterward?**

That order is backwards. Setup of the Claude Code self-hosted Agent Proxy (public beta) starts with the runners and goes through four steps:

1. Update every runner in the self-hosted environment before you issue that environment's first Agent Proxy key.
2. Set up the proxy on a VM of its own.
3. Point the runners at the proxy, and replace them under the runner egress rule, which limits what runners can reach.
4. Check that the runners actually use the proxy.

If the environment already has running runners, plan for each replacement to interrupt their sessions, which can lose unpushed work.